"Claude models explained: choosing the best model for your use case" is an Anthropic article written by Michael Segner and dated July 24, 2026. Its default recommendation is to start with the most intelligent generally available Claude model and use effort level to dial in performance and cost. Lower-tier models can then be tested as more latency- or cost-sensitive use cases arise. The article acknowledges the reverse route too: some organizations begin with the most cost-effective model and move up classes until the quality bar is met. Anthropic's model selection documentation includes both approaches.